An elevator-maintenance firm wants each service report tied to the exact configuration of the assistant that drafts it. The developer has been guessing the revision number from a changelog, and the guesses have drifted.

Claude Managed Agents hands the number back directly. The responses of `agents.create()` and `agents.update()` both contain `version`, the integer identifying that state of the agent, and the advice is to store it alongside `agent_id`. For an agent that already exists and whose number was never saved, `GET /v1/agents/{id}` returns the current latest in `.version`.

The stored pair is what pins a session, meaning one stateful interaction with the agent. With `agent` holding such a response, the Python SDK call is:

```python
session = client.beta.sessions.create(
    agent={"type": "agent", "id": agent.id, "version": agent.version},
    environment_id=environment_id,
)
```